**Does Anthropic have one course that walks through developing with Claude's API from start to finish? I keep finding scattered tutorials.**

Yes. Claude Academy (academy.claude.com) has a course called "Building with the Claude API". It opens with Accessing Claude with the API, then moves to Prompt evaluation, Prompt engineering techniques and Tool use with Claude. The middle covers RAG and Agentic Search (RAG stands for Retrieval Augmented Generation), Features of Claude and Model Context Protocol. The later modules are Anthropic apps, which is about Claude Code and computer use, followed by Agents and workflows. A Final assessment closes the course.